A vendor moves its MCP (Model Context Protocol) server to a new login system over the weekend. Leila's client still holds the OAuth client ID it obtained automatically from the old system, and she considers simply sending it to the new one.

The MCP specification, version `2026-07-28`, forbids that. A client detects a change of authorization server through updated protected resource metadata, which indicates the authorization server in use. When the change happens, clients MUST NOT reuse client credentials from a different authorization server and MUST re-register with the new one.

This applies to clients using pre-registered credentials and to clients like Leila's that persist credentials from Dynamic Client Registration, a mechanism deprecated as of `2026-07-28`. Her client therefore registers again with the new authorization server and stores the result under its `issuer` identifier. Client IDs based on Client ID Metadata Documents need no re-registration.